A project at a design agency has wrapped up, and the systems administrator needs to shut off the access Claude had while working on it. He dreads combing through each team member's accounts to find out what the agent touched under whose name.

Claude Tag spares him that search. Its access model, agent identity, is built around distinct Claude identities, which are the sets of connections and skills that admins define for Claude. Claude works through its own accounts, so its access is attached to an identity and isn't scattered across employees' logins. Revoking an identity ends Claude's access everywhere that identity was used.

Anthropic says this takes much less effort to manage than auditing individual agent actions across dozens of user accounts. The administrator revokes the identity that the project relied on, and the access it carried ends.